A user of a warehouse-inventory assistant reports that the Claude approval page listed no organization to choose, so she clicked the button that returns to the app. The developer's log shows `access_denied`.

Claude Platform OAuth linked billing, in beta on the Claude API, returns that error when the page has nothing to offer and the person returns this way. Four conditions produce an empty list:

* The person lacks the Admin or Billing role in every Claude organization.
* The app is live, and the person's only organization is the one that owns the app.
* The user profile the app sent is linked to an organization the person can't approve for. This case might return `user_profile_already_linked` instead.
* The person's only organizations are of a kind that can't link.

The developer should ask her to check her signed-in Claude account and her role, then send her to approve with a new pushed authorization request.